**Recipe: answering a Claude API response that holds both a server call and a client call**

*Use this when* a response has `stop_reason: "tool_use"` and contains a call that Claude made directly to a server tool (run by Anthropic) next to a call to a client tool (run by your code). An example is `web_fetch` with ID `srvtoolu_01HxbWnMRmbWyMfUtJKC45rA` alongside a user-defined `run_command` with ID `toolu_01PjgRJLbXrXEMZwDNYLnBqk`.

*What you are looking at.* A server tool's result block normally follows its `server_tool_use` block within the same assistant turn, paired by `tool_use_id`. Web search, for instance, produces `web_search_tool_result`. Here the result is missing because the API returned at once, without running `web_fetch`, to let your tool go first.

*Steps.*

1. Run each client tool. Leave the server tool alone.
2. Append the response to `messages` as an `assistant` message.
3. Append a user message that consists solely of `tool_result` blocks, one per client `tool_use` block:

```json
{
  "role": "user",
  "content": [
    {
      "type": "tool_result",
      "tool_use_id": "toolu_01PjgRJLbXrXEMZwDNYLnBqk",
      "content": "Linux demo-host 6.8.0-52-generic x86_64 GNU/Linux"
    }
  ]
}
```

4. Send the request with the same `tools` array.

*What comes back.* The assistant turn was still open. The API attaches your results to it, runs the deferred `web_fetch` call and lets Claude continue. The second response opens with the result block whose `tool_use_id` is `srvtoolu_01HxbWnMRmbWyMfUtJKC45rA`, followed by newly generated content and a fresh `stop_reason`. The `server_tool_use` block itself is not repeated, so match call and result by ID across the two responses.

*Caution.* Text placed after the `tool_result` blocks signals that the assistant turn is over. That leaves the server call unresolved, and the request fails with a 400 `invalid_request_error`.